`blocked_domains` lists hosts that a Claude Managed Agents web tool cannot reach. Its counterpart, `allowed_domains`, lists the only hosts the tool can reach. Either one goes on the `configs` entry for `web_search` or `web_fetch`, but a single entry may not hold both. Lists belong to individual tools, so a list on `web_search` says nothing about `web_fetch`. This entry keeps fetches away from one host:

```json
{ "type": "web_fetch", "name": "web_fetch", "enabled": true, "blocked_domains": ["ads.example.com"] }
```